Mateo, a data analyst, has a new laptop. His team uses Claude Code through Google Cloud's Agent Platform, and his first attempt ends with `Could not load the default credentials`.

The likely reason is that the Google Cloud CLI isn't authenticated in the shell he is using. He has two things to do. First he confirms that two environment variables, `ANTHROPIC_VERTEX_PROJECT_ID` and `CLOUD_ML_REGION`, are both set in that shell. After that he sets application default credentials, the default credentials that the error message says couldn't be loaded:

```bash
gcloud auth application-default login
```

Should the terminal work afterward while his VS Code or JetBrains extension keeps failing, he can start the IDE from a terminal where those variables are already exported.